After an hour with Claude Code designing a database schema, an architect wants to explore a completely different design. She needs all the background from the conversation, yet she also wants the original discussion left as it is in case the new idea fails.

Forking the session gives her both. Claude Code offers two ways to fork, the `--fork-session` flag and this command:

```
/branch
```

A fork copies the history into a new session ID and leaves the original session unchanged. She tries the alternative design in the copy and can return to the original later. Resuming would not do this job: `claude --continue` and `claude --resume` reopen the session under the same ID and append new messages to the existing conversation, so the experiment would become part of the original.